The `whatsapp-deliverability-and-quality` skill comes with WhatsApp Business Skills, a Claude marketplace plugin made by Automations.app. It is a diagnostic skill. According to the plugin's listing, it diagnoses WhatsApp message failures, quality issues, status gaps, templates, and changes in sender health.